**Q: What does error handling for an MCP tool look like in TypeScript? Code, please.**

The best practices reference in the mcp-builder skill (anthropics/skills repository) wraps the tool's operation in `try`/`catch`:

```typescript
try {
  const result = performOperation();
  return { content: [{ type: "text", text: result }] };
} catch (error) {
  return {
    isError: true,
    content: [{
      type: "text",
      text: `Error: ${error.message}. Try using filter='active_only' to reduce results.`
    }]
  };
}
```

On success, the tool returns a `content` array with one text item holding the result. On failure, it returns a result object with `isError: true`, and the text item contains `error.message` followed by a suggested next step. In this example, the suggestion is to try a filter that reduces the results.